Two replicas that read the same stored refresh token could both send it, and in Claude Platform Linked billing (beta) a used refresh token sent more than 30 seconds after its first use ends the customer's connection. Preventing that takes three habits. Let a single service own refreshes and run them serially for each customer. Persist the new refresh token ahead of any call with the new access token. And cover the whole span, from reading the customer's stored tokens to storing their replacements, with a lock shared by all replicas.